Indian national datasets on GDP, inflation, employment, industrial production and trade can be connected to an AI assistant, along with datasets on higher education, health, energy and environment. These nine subjects are not the complete range, since the description in the Claude marketplace ends its list with "and more." The connection is made by the MCP server of MoSPI, the marketplace listing for India's official statistics.